**Review: a teammate's onboarding notes for the Agent SDK Workshop**

A colleague drafted these notes for the anthropics/agent-sdk-workshop repository, which teaches the Claude Agent SDK for Python:

```
List breakouts:  ./workshop breakout freeform
Windows:         ./workshop check
Breakouts:       chief-of-staff, customer-support, sre-agent, freeform
Add your own:    see docs/
```

**Line 1.** This command runs a breakout and does not list them. A breakout is an exercise in assembling an agent for one use case. `./workshop breakout` alone prints the available ones, while `./workshop breakout <name>` runs the one named.

**Line 2.** The `./workshop` command is the single entry point for the whole workshop, but Windows users prefix it with `python`. The line should read `python workshop check`.

**Line 3.** Two of the six breakouts are missing. Add `00-warmup`, which rebuilds the demo's briefing task the breakout way, and `account-intelligence`, a pre-renewal account review for surfacing hidden churn risks. Short descriptions of the other four would help as well. `chief-of-staff` handles board meeting prep, email drafting and exec briefings. `customer-support` is ticket triage with KB-grounded responses. `sre-agent` investigates incidents by correlating deploys, metrics and runbooks. `freeform` is a blank canvas for your own use case.

**Line 4.** The recipes for adding tools, sub-agents and breakouts are in `extend/`. The `docs/` directory has the cheat sheet, FAQ and troubleshooting material. Please also name the remaining two directories: `01-guided-demo/` (one agent in four stages) and `02-breakouts/` (agents assembled from pre-built tools and sub-agents).